Dana, an event planner, starts a task from her phone on the train, asking Claude to tidy up the vendor spreadsheets saved on her laptop. Claude can see her email but not the spreadsheets, and she wonders what went wrong.

The cause is where she started the task. Claude Cowork runs in three places: the Claude desktop app, the web, and the Claude mobile app. Only the desktop app lets Claude work directly with files on her computer. A task begun on the web or on a phone can still reach her connectors, the links to apps such as email or cloud storage, but it cannot reach local folders.

For the spreadsheets, Dana should open the Claude desktop app on her laptop and start the Cowork task there. Her phone remains fine for tasks that rely only on connected apps.